**Describing a tool's parameters in a Kotlin MCP server**

A tool on a Model Context Protocol (MCP) server states which inputs it takes, what type each one has, and which of them are mandatory. A forecast tool, for instance, needs two numbers, a latitude and a longitude, and both must be present. In Kotlin, each input becomes one `putJsonObject` entry with `type` and `description` inside `buildJsonObject`, and the mandatory names go into a `listOf(...)`. The MCP Kotlin SDK (0.16.0) holds these as the `properties` and `required` arguments of `ToolSchema`.

```kotlin
ToolSchema(
    properties = buildJsonObject {
        putJsonObject("latitude") {
            put("type", "number")
            put("description", "Latitude of the location")
        }
        putJsonObject("longitude") {
            put("type", "number")
            put("description", "Longitude of the location")
        }
    },
    required = listOf("latitude", "longitude"),
)
```